**"Edit details" for a Claude Console Workspace**

"Edit details" is the option for modifying an existing Workspace in the Claude Console, a Workspace being a collaborative space within an organization. It is reached by clicking the ellipsis next to the Workspace in the Workspaces list. Two settings can be modified there: Workspace Name and Color. The changes are applied by clicking "Save". The default Workspace is an exception, since its name and color cannot be changed.